After an acquisition, a ticket-resale marketplace owns backends written in Java, Ruby and Rust, plus Python scripts. All of them must tell Claude Models on Google Cloud (Google managed) which venue a request is for, and each team is guessing at the class to import.

The venue is identified by a user profile ID, and the latest version of the SDK client for this platform sends it in the `anthropic-user-profile-id` header when given the ID in its user profile argument. The client is created under these names:

- Python: `AnthropicVertex`
- Java: `VertexBackend`
- Ruby: `Anthropic::VertexClient`
- Rust: `vertex::Client`
- C#: `AnthropicVertexClient`
- Go: `vertex.WithGoogleAuth()`
- PHP: `Anthropic\Vertex\Client`

`AnthropicVertex` is the base name, and the other six languages listed use their own form. Each team picks its line and moves to the latest SDK version.